Whether Claude can join an organization's Google Meet calls, and whether it can join calls with outside guests, are two separate settings controlled by an Owner. An Enterprise Owner has to turn on each of them. A Team Owner finds both already enabled by default and may turn either off. These settings belong to Claude Meetings, which Anthropic announced in beta on November 12, 2026.